**One screenshot size per session, same proportions as the screen**

Consistency and proportion are the two rules for picking screenshot dimensions when Claude operates a desktop: don't change the size during a session, and keep the display's aspect ratio. A 1280x720 image satisfies the ratio for a 2560x1440 monitor. Because the sizes differ, translation runs in each direction inside your driver. An incoming point of `[640, 360]` is acted on at display pixel `(1280, 720)`, and an outgoing cursor position is restated in screenshot pixels. This work belongs to your subclass of `BetaAbstractComputerToolset20260801`, the beta computer use class in Anthropic's Python and TypeScript SDKs.